**Decision guide: which Office agents signal answers your question?**

Claude Enterprise organizations and direct-provider deployments (Amazon Bedrock, Google Vertex AI, gateway) can send Office agents traces to a custom OpenTelemetry collector. Some answers are in span attributes and others in span events, the timestamped markers for lifecycle transitions and counter-equivalent signals.

- **How are actions being approved?** Group `agent.tool_execution` spans by `tool.accept_decision`: `manual` for approval of that specific action, `auto_accept` for standing approval given earlier, `deferred` for an action queued for later review.
- **Are conversations nearing the context window limit?** Count `agent.compaction` spans (CLIENT), one per auto-summarization. `compaction.tokens_saved` is the difference between `compaction.pre_tokens` and `compaction.post_tokens`, `compaction.success` is a boolean, and `compaction.trigger` currently reads `reactive` every time. The events are `compaction_start`, `compaction_complete` and `compaction_error`.
- **What was attached?** With Claude.ai sign-in only, `file.upload` spans give `file.upload.filename` (user-generated content), `file.upload.size_bytes`, `file.upload.mime_type`, `file.upload.success` and `file.upload.file_id`, the Anthropic Files API identifier. The root `agent.query` span has a `file_upload` event with `file_id`, `mime_type` and `content_category`.
- **When did a model call start responding, finish or fail?** Use `first_token`, `stream_complete` and `stream_error` on `agent.stream`.
- **What kind of exception occurred?** Read `exception.type` on `stream_error`, `compaction_error`, or the `exception` event of `agent.query` or `file.upload`.
- **How far do Word edits get?** Compare `office_agent.doc_edit_received_total`, `office_agent.doc_edit_parsed_total`, `office_agent.doc_edit_applied_total` and `office_agent.doc_proposed_edit_reviewed_total`. These funnel events are Word's; PowerPoint and Outlook add nothing to the common schema.